Some workspace data can be held in a bucket inside the customer's cloud account, on Amazon S3 or Google Cloud Storage, so that it does not sit in storage that Anthropic manages. In the Enterprise Frontier Safeguards (EFS) beta, this arrangement is called customer-owned storage. The customer sets up the bucket and gives Anthropic access to it.